**Request IDs that support needs for fallback credit**

Request IDs identify the calls involved in a fallback credit problem, and support should be given two of them. The first belongs to the refusal, the response in which a model declined the request. The second belongs to the retry, the request sent to another model with the credit token. Fallback credit is a Claude Platform beta, enabled with `fallback-credit-2026-07-01`, that avoids paying twice to cache the conversation.